A project manager at an insurance broker has picked five volunteers from IT to try the company's new Claude setup, and plans to ask whether it "seems fine." A pilot of Claude Desktop on 3P, the desktop app on a third-party cloud provider, needs more variety and a test list.

The group should mix roles. Where they apply, it includes a Claude Code CLI developer, a user of each restricted model, and a user from each identity group. Together they test:

- The history import and the Primary Owner's history
- Each connector
- Web search on each network users work from
- What users see when a request is flagged
- Resuming a CLI session
- Cost reporting by user, and how spend appears in the provider's billing console

The team fixes what the pilot finds and updates the user guide before moving each wave.